**Only `/mcp` is served**

One path, `/mcp`, reaches the MCP (Model Context Protocol) server in the Cloudflare Workers scaffold that Anthropic's `build-mcp-server` skill provides. When `url.pathname` equals `/mcp`, the request is forwarded to the example class `MyMCP`:

```typescript
return MyMCP.serve("/mcp").fetch(request, env, ctx);
```

Every other path receives a 404 response:

```typescript
return new Response("Not found", { status: 404 });
```

Both lines live in the `fetch(request, env, ctx)` handler of the Worker's default export in `src/index.ts`.